While planning a nightly job that has Claude tag photos' captions for a stock-image marketplace, a developer writes "generate secret, find a place to keep it" as step one. He would rather not look after one more long string, but he assumes that every call to Claude starts with one.

That assumption is too strong. A Developer API key, the secret that lets code call Claude, is one way to authenticate to the Claude API, and some authentication methods don't use a key at all. Before creating anything, he can compare the options under "Choose your path" on Claude Platform's Authentication page and pick a method that needs no key.

If a key does turn out to suit the job, he creates one in the Claude Console and must copy it immediately, since the full key is shown only once.